**Q: Bedrock fleet, OTel logs working, zero `internal_error` events. Misconfigured?**

Probably not. Claude Code skips the `claude_code.internal_error` event entirely when it runs against Amazon Bedrock, so an empty result is expected there. That event is the OpenTelemetry record Claude Code writes when it catches an unexpected internal error. The same suppression applies on Google Cloud's Agent Platform and on Microsoft Foundry. There is also one non-platform condition: the event isn't emitted when `DISABLE_ERROR_REPORTING` is set. In any of these four situations, don't read the absence of `claude_code.internal_error` as evidence that no internal errors happened, and don't treat it as a sign that your logs exporter is broken.